**Q: We run a coding agent on Claude Opus 5.5 with default settings. Someone suggested letting it consult a stronger model. What would we gain, and what would it cost?**

Anthropic tested that arrangement, in which an executor model does the work and consults an advisor model. On its internal agentic-coding benchmark of 370 repository tasks, Claude Opus 5.5 as executor at `high` effort, advised by Claude Fable 5.1, reached 90.1% for $2.92 USD per attempt. Claude Opus 5.5 by itself at `medium`, its default effort, scored 86.6% for $0.84 USD. The move buys 3.5 points at roughly 3.5 times the spend. The executor's effort also rises in that comparison: Claude Opus 5.5 alone at `high` scored 88.4% for $1.38 USD per attempt.